Who created an Anthropic credential profile decides how it gets renewed once Claude Code reports its login as expired. An administrator-provisioned credential needs a replacement from the administrator. A profile written by some other tool, neither the keyless Console sign-in nor `ant auth login`, needs a new sign-in through that same tool. Trying to fix the latter from Claude Code yields an API key and an unchanged profile if you run `/login` and choose **Sign in with your Console account**.